**I have an admin API key for a third-party service lying around. Any harm in putting that one in the vault for my agent?**

Use a narrower key if you can. In Claude Managed Agents (beta), a vault is the store for the credentials that a session uses, and the agent can do anything a stored key allows. An admin key therefore hands the agent admin powers, even when the task calls for very little.

Scope the key minimally: give it the permissions the task requires and no more. Every extra permission increases the blast radius, meaning the amount of damage possible if the agent behaves unexpectedly. If the job only reads records from the service, a key that can also delete them adds risk with no benefit to the task.